**Decision Guide: Three Zoom Contact Center Failures and Where They Point**

The partner-built Zoom plugin in Anthropic's knowledge-work-plugins repository contains a Contact Center Web 5-Minute Preflight Runbook for use before deep debugging. Its fast decision tree is the seventh of eight checks. It comes after integration surface, required credentials, lifecycle order, event and state handling, cleanup and upgrade posture, and quick probes, and only the source checkpoints (links to documentation) follow it.

**First, run the quick probes.** The runbook lists three:

- The engagement context and status APIs return valid values.
- The start/end flow works once, end-to-end, for the target channel.
- Listener callbacks fire on switch and end events without stale state.

**Then match the symptom to its cause.**

| Symptom | Cause named by the runbook |
|---|---|
| The UI does not open | An invalid `entryId` or `apiKey`, or a missing init/listener sequence |
| Events are missing | A listener was registered too late or detached unexpectedly |
| Rejoin or resume fails | A mismatch in lifecycle callbacks or in the deep-link/scheme configuration |

In the first row, `entryId` and `apiKey` are the integration's credentials, and the init/listener sequence means initializing the SDK context and registering listeners before taking actions.

Each row offers two candidates. A UI that never appears calls for a look at both the credential and the startup sequence. Absent events call for checking when the listener was attached and whether it stayed attached. A user who cannot rejoin or resume leads to the lifecycle callbacks and to the deep-link or scheme settings.